**Claude had been subscribed to a pull request from an old Slack thread, and the updates just stopped. No warning at all. Could our retention setting be responsible?**

It could be. On the Enterprise plan, **Retention period for Claude Tag sessions** can delete Claude Tag sessions that have been inactive longer than the period your organization set, which is 30 days or more. When a deleted session still had ongoing activity attached, that activity can end without notice.

Three kinds of activity are affected: following another channel, being subscribed to a pull request, and watching a published page. If your thread's session was deleted under this setting, its pull request subscription may have ended with it.